The bucket is plainly visible in her AWS console, yet Zoom reports "Bucket not found." Agnieszka, who manages infrastructure for a language-exchange startup, can't see why Zoom fails to reach it.

Her company records sessions with Zoom Video SDK BYOS (Bring Your Own Storage), which saves cloud recordings directly into an Amazon S3 bucket. The BYOS guide in the partner-built Zoom plugin of Anthropic's knowledge-work-plugins repository attributes "Bucket not found" to a wrong region or a wrong bucket name. Its fix is to verify that the bucket name and region match exactly.

Agnieszka compares the name and region saved for the storage location in Zoom with those of the real bucket, character by character. After correcting any difference, she can click **Manage Storage**, then the **ellipsis** → **Verify**, which tests region, bucket, and credentials.